**Refresh token rotation for Claude connectors**

Refresh token rotation replaces a refresh token with a new one and invalidates the old one. A remote MCP server's authorization server should rotate for Claude's public-client connections. Dynamic Client Registration (DCR) registers Claude as a public client, and a Client ID Metadata Document (CIMD) normally does the same. The MCP authorization spec takes over OAuth 2.1's rule that public clients' refresh tokens be rotated or sender-constrained. A server that rotates must include the replacement token in the very response that invalidates the previous one.